A spreadsheet may show a Claude app spending less if easy requests skip the big model. Two conditions stand between that estimate and a real saving. The pricing has to cover the whole mix of traffic the app receives, because the savings exist nowhere else, and the predictor that sorts requests by difficulty has to have been tested. A difficulty router whose predictor has not been tested has savings on paper only.